At month end, Grace in accounting added up the spend shown for every skill and got less than the total in her company's Claude spend report. She assumed that rows were missing.

The shortfall is expected. In the Claude API's Get Skill Usage response (`GET /v1/organizations/analytics/skills`, available on Claude Enterprise plans with a `read:analytics` API key), `estimated_overage_spend` takes each member's daily post-discount, pre-credit metered overage spend and allocates it across the skills that member used. The cost basis matches the organization's spend reporting and the Cost & Usage API, so Grace can set per-skill figures directly beside those totals.

Spend with no skill attribution is not represented, including any day on which a member invoked no skill. Skill rows therefore sum to at most the organization totals. The values are decimal strings in cents for USD, and they are estimates.